**Our gateway sorts upstream calls purely by HTTP status code. Which code should I map to "Claude declined this"?**

None will work, because a Claude API refusal arrives with status 200. A refusal is the response you get when a safety classifier declines a request, and it counts as a normal response. The status is 200 when the refusal comes before any output, and it's also 200 when the refusal cuts the output off partway.

A layer that looks only at status codes passes refusals along as successes. The same goes for error handlers and automatic retries: neither one catches them. Detection belongs in code that parses the response body, so put the check wherever your app reads the message and test whether `stop_reason` equals `refusal`.